The ticket assigned to a new hire at a fleet-maintenance software company says only "remove the old bus operator entirely." The operator used Enterprise Frontier Safeguards (EFS) on Claude Platform, and its user profile has a linked workspace, so one delete call won't do. The sequence has five steps:

1. Stop every request carrying the user profile ID, then have the customer respond to open Safety Cases and wait until they close.
2. Download needed files and results, and delete those that must be erased.
3. Archive each linked workspace, following the steps for an attached user profile. This detaches the bucket and can't be undone.
4. Wait 3 hours if a bucket was attached, because the API refuses the delete until then.
5. Send the delete request.

File handling precedes archiving because archived files and message batch results can't be downloaded or deleted.